**How do I count levels in a plugin path?**

*Is `onboarding-main/skills/hr/forms/SKILL.md` three deep, four or five? `onboarding-main` is just the folder wrapping my ZIP.*

Five. For a Claude Enterprise Plugins API upload, depth counts the file name as a level, and it also counts a top-level folder that wraps the archive. The maximum is 12 levels, so a wrapped archive leaves room for ten folders between the wrapper and the file.

The wrapper counts toward path length too. A path may be up to 472 characters including that folder, so a long wrapper name uses up part of the allowance for every file. A single file name is limited to 255 characters. If you are close to the depth or length limit, zipping without the wrapping folder helps with both.